A firm whose NDA review Project in Claude is already running may also handle other agreements in volume, such as MSAs, vendor agreements and employee contracts. The method carries over to them. A team reviewing about 15 MSAs per month, for instance, gives Claude its MSA playbook and template and requests a separate standards guide plus project instructions. Those two outputs set up a new MSA Review Project.